**Is there a way to get new Claude Desktop releases earlier?**

Yes, provided you're on Claude Desktop v4.29.0 or later. Change the **Release channel** setting to **Latest**, which delivers new versions sooner than **Stable**.

To find it, go to **Settings > This computer > System**. If your Settings menu has no **This computer** entry, look under **Settings > Desktop app** instead. To confirm that your app is new enough, open **About Claude**, which is under the **Claude** menu on macOS and the **Help** menu on Windows.